Hannah, an IT consultant, wrote a script for one client that lists the people in charge of their Claude organization by filtering on `admin`. Her next client is on Claude Enterprise, and she wonders whether the script carries over unchanged.

It needs new values. The `roles[]` filter of the Claude API's List Users endpoint, `GET /v1/organizations/users`, narrows members by role, and what it accepts depends on the type of organization:

- Console and API organizations: `user`, `developer`, `billing`, `admin`, `claude_code_user`.
- Claude Enterprise organizations: `user`, `owner`, `primary_owner`, `membership_admin`, `managed`.

Only `user` appears in both sets. For the Enterprise client she swaps `admin` for Enterprise roles, repeating the parameter so that members matching either value are returned:

```bash
curl -G https://api.anthropic.com/v1/organizations/users \
    -d 'roles[]=owner' \
    -d 'roles[]=primary_owner' \
    -H 'anthropic-version: 2026-10-21' \
    -H "Authorization: Bearer $ANTHROPIC_API_KEY"
```